In the "Claude Code: Foundations" webinar, Anthropic teaches how to give Claude Code its first task. The steps shown are installing the CLI (command-line interface), pointing it at a real repository, and running the agentic loop on a live bug. That loop, the cycle Claude Code works through on a task, has four steps: read, plan, act, observe.